# Troubleshooting HealthEx Connector Setup in Claude

These entries cover snags when linking personal health records to Claude through the HealthEx connector, which is available on Claude Pro, Max, and Ultra in the United States.

**Setup won't complete on my phone's Claude app.**
The first-time connection cannot be made from the Claude Mobile app. Switch to Claude.ai or the Claude Desktop App, go to Settings > Connectors, locate "HealthEx", click "Connect", choose whether Claude may access HealthEx, and continue with HealthEx's identity verification and consent steps.

**I don't have the login for a health system that HealthEx found.**
Choose Skip Records from this Provider. The same option applies when you simply don't want that set of records included. The remaining portals can be logged into one by one.

**My portal is asking for consent even though I already gave it.**
This is expected. Each portal asks you to allow that provider to give HealthEx access. On EPIC sites the data sets start out checked, so unselect anything you want left out. You must then pick a duration, and any timeframe is acceptable.

**One of my clinics is not on the list.**
Use Add a Provider and search by clinic or health system name. The closest matches by location appear at the top. Select one, log in, and repeat for every provider you need.

**I finished, but Claude has no records yet.**
Clicking Access Records starts background retrieval and preparation, which runs 10-30 minutes depending on record type and size. Click Finish and Return to Claude and wait for the email confirming that the records are connected.